**Q: How does the server cert have to link back to the CA? I'm issuing it myself for a Claude Enterprise MCP tunnel and want to get the chain right.**

Two links are required. The first is the signature: the certificate authority (CA) has to sign the server certificate directly. That CA must also be active on the tunnel, meaning it has been added, has not been revoked, and has not expired.

The second link is a pair of extensions. The server certificate must contain an `AuthorityKeyIdentifier`, and its value must match the `SubjectKeyIdentifier` of the signing CA. A certificate that omits `AuthorityKeyIdentifier`, or carries a value that differs from the CA's, does not meet the requirements.